Sofia is refining the wording of a skill in her marketing team's Claude Code plugin. After each edit she quits Claude Code and launches it again to see the result.

Restarting isn't needed. Inside the running session, `/reload-plugins` applies the plugin edits she has saved to disk:

```text
/reload-plugins
```

It prints a single `Reloaded:` line with counts. Sofia then has two ways to confirm that a skill loaded. She can type its command in the `/plugin-name:skill` form, such as `/my-plugin:hello` for a `hello` skill in a plugin named `my-plugin`. Alternatively, she can run `/plugin` and find the plugin in the **Installed** tab.